**Q: Captions and Mirage Studio: same company? What does each one do?**

Yes, both products come from Mirage, which is listed under Creative content in Anthropic's "Powered by Claude" directory of businesses that use Claude. Captions is for generating and editing short-form videos. Mirage Studio is for scaling video production. According to Mirage's listing, the two products are powered by Mirage's own foundation models, and they allow creators, teams and brands to ship more often with higher-quality content. The listing names these as the company's two products.